Seeding work with a system-level event is possible in Claude Managed Agents only on one of the two paths that take seed events. Scheduled deployments permit it in their `initial_events`. Sessions created through the session create call do not, and they take only `user.message` and `user.define_outcome` events in the array of that name. The event type that separates the two paths is `system.message`.